**Contexts where Claude Code artifacts are off by default**

Claude Code artifacts, the live web pages Claude Code publishes to claude.ai, are off by default in several situations. They are off in the Agent SDK, in the GitHub Action, and in MCP-server contexts. They are off when you run Claude Code with the `-p` flag from your own terminal or scripts. They are also off when the `CLAUDE_CODE_DISABLE_NONESSENTIAL_TRAFFIC` variable is set.